Ingrid is choosing a heat pump supplier for the housing co-op she chairs, and she has been asking Claude to search widely and compare options in depth. After a few of these long investigations, her paid top-up balance dropped faster than it does with ordinary questions.

She was using Research mode, and the balance is her usage credits, the pay-as-you-go funds available on Claude's Pro, Max, and Ultra plans. In Research mode, usage credits apply once the plan's included limits are exceeded. Research sessions may consume tokens more quickly because they involve multiple searches and comprehensive analysis, and usage on credits is billed at standard API rates. Before her next round of supplier research, Ingrid can check her consumption in Settings > Usage and set a monthly spend limit with "Adjust limit."